Five steps, in a fixed sequence, lead to starting video or audio with the Zoom Video SDK: create the client, initialize it, join, get the media stream, then start video or audio.

```
client = ZoomVideo.createClient()
await client.init(...)
await client.join(...)
stream = client.getMediaStream()
await stream.startVideo()
await stream.startAudio()
```

The last two lines are the calls of the fifth step. Making these calls out of order is a very common bug, according to the partner-built Zoom plugin for Claude, which sets out the sequence in its reference "Forum-Derived Top Questions (Video SDK)".